A graduate student has a file ID from a lab mate's script and an Anthropic API key. Before writing any code, she wants to check from her terminal what that file is called and how large it is.

One curl command to the Claude API's Get File Metadata endpoint does this. The endpoint, `GET /v1/files/{file_id}`, is among the beta files endpoints and returns details about the file with that ID. She sets `FILE_ID` and `ANTHROPIC_API_KEY` in her shell and runs:

```bash
curl https://api.anthropic.com/v1/files/$FILE_ID \
    -H 'anthropic-version: 2026-10-21' \
    -H "Authorization: Bearer $ANTHROPIC_API_KEY"
```

The ID goes at the end of the URL, the version header is `2026-10-21`, and the key is sent as a Bearer token in the `Authorization` header. A 200 response is a `BetaFileMetadata` object, where a sample shows `filename` as `document.pdf` and `size_bytes` as 102400.